**I'm new to evals. Why would Box run the same test over and over instead of once?**

Box's customers tend to run the same task across every contract or invoice, so Box wants to know how consistent a model is across repeated runs. Yashodha Bhavnani, VP of AI Products at Box, an Intelligent Content Management platform, said: "One run tells you what a model can do, repeated runs tell you what it will do." Bhavnani added: "Inconsistency doesn't just cost you the bad deliverable; it costs you the ability to trust the good ones." Consistency is one measure among several. On the same run that it grades for quality, Box also tracks tokens, cost, time to finish, and the tools the model called.